Rosa sells hand-poured candles on Etsy, and she suspects that shoppers searching for candles like hers never come across them. She doesn't know whether the trouble lies in her titles, her tags or something else.

SEO Optimize Listing for Etsy, a plugin in the Claude marketplace, covers all of those parts. SEO means search engine optimization, or shaping a listing so that search can find it. The plugin checks a listing's SEO, writes a clear title and 13 tags from keyword data, improves the description, and sets the right category and attributes. Attributes are item details such as colour, occasion or size.

Rosa can get it from the plugin's page in the Claude marketplace by choosing "Add to Claude". The marketplace listing says she would approve every change to her candle listings.